**The extraction schema**

The extraction schema, written by the developer, is the contract between the model and the rule engine in the Claude Cookbook guide "Content policy enforcement with Claude". It is the complete set of facts that can be known about a piece of content. Some fields are objective, like the boolean `price_or_rate_shown`. Others are bounded judgments, like `text_coverage`, limited to low, medium or high. Choosing that mix sets how much judgment the pipeline allows. The Python notebook loads a 17-field schema for ad creatives:

```python
import json
import pathlib

DATA = pathlib.Path("data")
schema = json.loads((DATA / "ad_creatives" / "schema.json").read_text())
```